A pharmacologist planning animal studies has two opposite wishes for a designed binder. It should ignore the target's human relatives, yet still recognise the mouse and monkey versions. Check A6 of Anthropic's binder-gauntlet skill, the specificity and cross-reactivity panel, covers both, and it runs when the sequences are available or can be staged.

Each design is co-folded, meaning predicted together with another protein, against the target's closest human paralogs, same-family domains and 1–2 unrelated same-fold decoys. Low confidence is the desired result there. Each design is also co-folded against mouse and cynomolgus orthologs, where cross-reactivity is usually wanted for animal models and is reported as such.

The skill warns that co-folding confidence discriminates on-target from off-target only roughly, and it says to state this in the report. It reserves the full panel, an expensive check, for leads before the final pick.